**Checking an organization's External Storage from a shell**

From a terminal where `ANTHROPIC_API_KEY` holds the API key, one curl command retrieves an organization's External Storage from the Claude API. The key travels as a Bearer token in the `Authorization` header, beside a version header and a beta header, and the request has no body:

```bash
curl https://api.anthropic.com/v1/organizations/external_storage \
    -H 'anthropic-version: 2026-10-21' \
    -H 'anthropic-beta: efs-2026-10-01' \
    -H "Authorization: Bearer $ANTHROPIC_API_KEY"
```

This command invokes the beta endpoint List External Storage, `GET /v1/organizations/external_storage`.